**Availability of Claude's enterprise search**

Enterprise search, the Claude feature that searches across a company's connected tools through a shared project, was enabled for all Team and Enterprise organizations as of October 16, 2025. Being enabled did not make it ready for use. Anthropic said that admins customize the project and curate data sources for their organization before teams can use it.